A bicycle shop's PHP storefront passes customer messages to Claude Managed Agents (beta). Right after the SDK upgrade for Claude API version `2026-10-21`, the chat page crashes with "Unknown named parameter" where a text block is built.

The cause is a leftover `type:` argument. A required `type` property with only one possible value is now a string that defaults to that value, as in `Anthropic\Messages\TextBlockParam`, and `with()` no longer takes it:

```php
// Before
ManagedAgentsTextBlock::with(text: 'Hello Claude!', type: Type::TEXT);

// After
ManagedAgentsTextBlock::with(text: 'Hello Claude!');
```

Calls written without argument names need a look too. In a positional call to `with()`, the arguments that came after `type` each move up by one place, so the old type value has to be removed there as well.